ListDeploymentRuns returns the runs of one deployment in Claude Managed Agents (beta) as a paginated list. Each run is the record of a trigger attempt, scheduled or manual. The deployment is chosen with the `deployment_id` query parameter, and `has_error=true` filters the list to failures:

```
GET /v1/deployment_runs?deployment_id=...
GET /v1/deployment_runs?deployment_id=...&has_error=true
```

The Python method is `client.beta.deployment_runs.list`; TypeScript uses `client.beta.deploymentRuns.list`.